`"omitted"` is a value of the `thinking.display` field, which Anthropic introduced for extended thinking on the Claude API on March 16, 2026.

```
thinking.display: "omitted"
```

With this setting, responses still included thinking blocks. Each block's `thinking` field came back empty, while its `signature` was preserved. Keeping the `signature` maintained continuity across the turns of a multi-turn conversation even though the thinking text was absent.